`POST /v1/messages/count_tokens` is the endpoint of the Token Counting API in the Claude API. Its job is to count the tokens in a message before that message is sent to Claude. Developers use the count for two purposes: managing costs and managing rate limits.

```http
POST /v1/messages/count_tokens
```